An operations lead keeps a spreadsheet of the logins his team's agents use: where each one is stored, what it's called, when it was added and whether it has been retired. He types every row by hand.

The Claude API's Managed Agents beta already reports these details. When a credential is created in a vault with POST `/v1/vaults/{vault_id}/credentials`, the returned `BetaManagedAgentsCredential` object carries more than `type`, `id` and `auth`:

- `vault_id` identifies the vault that the credential belongs to.
- `created_at` and `updated_at` are RFC 3339 timestamps.
- `metadata` is a map of arbitrary key-value strings, such as `{"environment": "production"}`.
- `display_name` is a human-readable name, optional and nullable.
- `archived_at` is the time the credential was archived, or null if it isn't archived.

His script can fill each row from these fields, allowing for a missing or null `display_name`.